On disposable lab machines, Ingrid has Claude Code, with the PowerShell tool enabled, run teardown commands that clear top-level drive folders through `cmd`. They keep getting denied. She added the opt-out variable to the `env` block of her settings file, and nothing changed.

Claude Code ignores `CLAUDE_CODE_DISABLE_POWERSHELL_CMD_RM_DENY` in a settings file's `env` block. It has to be set in the environment that launches Claude Code:

```powershell
$env:CLAUDE_CODE_DISABLE_POWERSHELL_CMD_RM_DENY = "1"
claude
```

That turns off the check, present in Claude Code v2.1.283 or later, that denies `rd`, `rmdir`, `del`, and `erase` run through `cmd` against system paths: the filesystem root, drive roots, their top-level directories, and the home directory. The variable affects only the `cmd` check. `Remove-Item` on a system path stays denied in every permission mode whether or not Ingrid sets it.